**Q: Total beginner here. I've never sent a request to Claude through Vertex AI. Where in the Claude Academy course should I look for the basics?**

Start with "Accessing Claude with the API", the opening module of the Claude Academy course "Claude with Google Cloud's Vertex AI". Its lessons, in order, are:

- Accessing the API
- Vertex AI Setup
- Making a request
- Multi-turn conversations
- System prompts
- Temperature
- Response streaming
- Controlling model output
- Structured data

The first three lessons take you from access and setup to making a request. The remaining six deal with conversations that span several turns, system prompts, temperature, streaming and shaping the output. A quiz on accessing Claude with the API finishes the module.